A fiscal year whose first quarter covers June through August, whose second covers September through November, whose third covers December through February and whose fourth covers March through May closes with a May year-end. The earnings-analysis skill's workflow, part of the earnings-reviewer plugin in anthropics/financial-services, lists this pattern among its fiscal calendar examples and attributes it to Nike.